A hotel chain's access-management tool gave the front-desk team a separate rule for a guest-messaging plugin. The developer now wants those employees treated like everyone else and wonders whether to copy the company-wide value onto the team.

Removing the team's rule is the direct route. In the Plugins API for Claude Enterprise, an installation setting says who can use an organization-owned plugin, and a group's setting is addressed by its `rbac_group_` ID. Sending `DELETE /v1/organizations/plugins/{plugin_id}/installation_settings/{target}` with that ID as `{target}`, using the `write:plugins` scope, removes the group's setting.

Afterward, the group's members fall back to the organization-wide value, or to the setting of another group they belong to. A front-desk employee who is also in a managers group with its own setting may therefore land on that group's value.